Teams that call the Claude Files API through a cloud provider audit those requests with the provider's logging, which has to be switched on. On Claude Platform on AWS, that means AWS CloudTrail data events. On Claude Models on Google Cloud (Anthropic managed), it means Data Access logs in Cloud Audit Logs. One gap applies to Google Cloud: file actions performed in the Claude Console may be absent there, and the Compliance API's Activity Feed, once turned on, is the place to see them.